**Retained thinking and a larger context window**

The context window and output limit of Claude Sonnet 5.6 both exceed those of Claude Sonnet 4.5, Claude Sonnet 4 and Claude Haiku 4.5. A second difference from those three models affects billing. Thinking, the reasoning that Claude Sonnet 5.6 does in a turn, isn't removed on later turns: it stays in context and is charged as input. Conversations with many turns can therefore cost more than they did before the migration.